**FFmpeg screenshots for visual inspection**

FFmpeg can help a Claude video creation agent inspect a video as well as generate it. A system prompt instruction can direct Claude to use FFmpeg to extract screenshots from the video at regular intervals, which lets Claude visually inspect the output. A further instruction can tell Claude to compare the generated content against the original requirements. Together they give Claude a way to check that visual elements appear as expected.